**Does a successful response prove that automatic caching did something?**

*My test only checks that the Claude call didn't fail after I added the top-level `cache_control` field.*

A clean response is not proof. Automatic caching aims its breakpoint at the end of the prompt, and when the last block is not eligible as a breakpoint target, the system silently walks backward to the nearest block that is. Should no eligible block exist, caching is skipped for that request. Neither case produces a warning.

A request can therefore succeed with a shorter cached prefix than you expected, or with nothing cached. Look at the usage data as well; in the Python SDK, `print(response.usage.model_dump_json())` prints it for a `response` returned by `client.messages.create`.